`is another spelling of "<reserved>", a reserved marketplace name` is the failure Claude Code v2.1.280 or later reports when you add a plugin marketplace whose name is a variant of a reserved one. A variant differs only by a trailing dot, or by a symbol other than an underscore in place of a hyphen. For example, `claude.code.plugins` counts as `claude-code-plugins`. A marketplace already registered under such a variant stops loading.